**`modelPicker` in Claude Desktop's Code tab**

`modelPicker` is a Claude Code setting that the model picker doesn't follow in a local session of Claude Desktop's Code tab. There, the picker lists the models available to each user's account. To limit those models, set `availableModels` instead, a restriction that Desktop's Claude Code sessions enforce the same way as the terminal CLI. `modelPicker` still applies in the terminal and can remain set.